**Add it** and **Open IP allowlist** are the self-service controls for a blocked admin or owner (owner or primary owner in Claude Enterprise). They depend on the checkbox that allows access to the IP allowlist (beta) settings page from any IP address. Click **Open IP allowlist** in the Claude Console or Claude in a browser, or go directly to the settings page. Click **Add it** to list your current address, or turn off the allowlist, then click **Save** and confirm. Access can take up to 15 minutes to return.